**Is the JSON Schema format for Claude tool arguments something Anthropic invented for AI tool calling?**

No. JSON Schema isn't tied to AI or to tool calling at all. It is a widely used specification for data validation, and it has existed for years. The AI community picked it up because it offers a convenient way to describe a function's parameters and to validate data. When you define a tool for Claude, the `input_schema` part of the tool specification is written in standard JSON Schema format, so any experience you already have with JSON Schema from other projects carries over to describing your tool's arguments.